The demand-letter workflow in the litigation-legal plugin, part of Anthropic's claude-for-legal repository, has a single shape with four stages: intake → draft → send → checklist. It applies to every demand letter, and it does not change according to whether the letter later becomes a matter, meaning an item tracked in the counsel's portfolio. This shared shape is one of the reasons the plugin keeps demand work in its own `demand-letters/` folder.